**How to look up saved instructions for a short list of named users**

When you already hold a few `user_...` IDs, the Compliance API's user preferences endpoint can return just those people. The endpoint is in beta and works only for Claude Enterprise organizations.

1. Use a Compliance Access Key with `read:compliance_user_data`. Holding `read:compliance_org_data` alone yields 403 Forbidden.
2. Pass the IDs in `user_ids[]`, which accepts no more than 10.
3. Decide on `include_unset`. Without it, a named member appears only if at least one value is set and the instructions are not withheld. With `include_unset=true`, each named current member appears, with `null` for values that are unset or withheld.

```bash
curl --fail-with-body -sS -G \
  "https://api.anthropic.com/v1/compliance/organizations/91012d09-e48b-438e-a489-1bebfd8fa6f9/user_preferences" \
  -H "x-api-key: $ANTHROPIC_COMPLIANCE_ACCESS_KEY" \
  -H "anthropic-version: 2026-10-21" \
  --data-urlencode "include_unset=true" \
  --data-urlencode "user_ids[]=user_01WxYzAbCdEfGhJkMnPqRsTu"
```

4. Read each record. `user` holds `id` and `email_address`, `conversation_preferences` holds the **Instructions for Claude** text from claude.ai, and `cowork_global_instructions` holds the **Global instructions** text from Cowork. Since both settings belong to the account, querying another Claude Enterprise organization that the member belongs to returns the same text.
5. Check `next_page` even for a small lookup. The default `limit` is 20 (maximum 100), but a page may contain fewer results than `limit`, or none, while more pages remain. The list ends when `next_page` is `null`, which coincides with `has_more` being `false`.
6. For a further page, send the token unchanged as `page` and repeat `include_unset` and `user_ids[]` with identical values. Different values produce 400 Bad Request.